Claude Managed Agents is not eligible for HIPAA. The ineligibility applies to all Managed Agents sub-features, so no part of the feature has a different HIPAA status. Managed Agents is in beta on the Claude API and Claude Platform on AWS, and the endpoints covered by this status are `/v1/agents`, `/v1/sessions` and `/v1/environments`.